**One of our teams runs self-hosted Claude Managed Agents on AWS and another on Google Cloud. Can both paste the same secret manager block and only change the type?**

Changing the type isn't enough, because the location setting and the prefix rule differ as well. AWS Secrets Manager needs the Region that holds the secrets and a prefix ending in `/`:

```yaml
secret_store:
  type: aws_secrets_manager
  region: us-west-2
  prefix: agents/
```

Google Cloud needs the ID of the project that holds the secrets and a prefix ending in `-` or `_`:

```yaml
secret_store:
  type: gcp_secret_manager
  project: my-project-id
  prefix: agents_
```

`secret_store.region` applies only to AWS, and `secret_store.project` applies only to Google Cloud. The prefix begins the name of each secret that the server creates for vault credentials, and no single ending satisfies both stores.